Before pointing a script at organization webhooks in a Claude Console organization, check what workspace its access token is tied to. A token bound to the default workspace qualifies, and so does one with no workspace binding. A token scoped to some other workspace doesn't meet the condition. The credential in question is an access token carrying the `org:admin` scope, which Claude Platform's organization webhooks endpoints accept under that workspace rule.